**Changing effort without losing workflow orchestration in Claude Code**

From Claude Code v2.1.284 on, you can move the `/effort` slider to `medium`, or choose a level in the `/model` picker, and Claude keeps orchestrating dynamic workflows if it already was. The reverse holds too: a session at `medium` remains at `medium` after you enable or disable the orchestration through `/effort` or its settings key. A level imposed by an effort cap or by `CLAUDE_CODE_EFFORT_LEVEL` doesn't switch it off either. The setting that behaves this way is ultracode.